Chat replies work fine in a personal-budgeting assistant on `claude-fable-5-2`, which already tells Claude to discard earlier reasoning that no longer matches the history. Its length check, though, goes through a separate HTTP helper, and the developer wonders whether that call needs some opt-in of its own.

It needs the same one. Token counting on the Claude API accepts `prefix_mismatch_behavior`, the setting for thinking blocks that fail the prefix check because earlier content changed, under the beta header that Messages requests use:

```text
anthropic-beta: thinking-binding-controls-2026-08-01
```

Add that header to the helper, along with the setting:

```json
{
  "thinking": {
    "type": "adaptive",
    "block_binding": {
      "prefix_mismatch_behavior": "drop_block"
    }
  }
}
```

Send both on each request, since the API doesn't store the setting between requests. If the error still asks for the header, the header didn't arrive.